**What `mcp_server_id` points to**

The `mcp_server_id` field of `admin_connector_request_resolved`, an activity in Claude Enterprise's Compliance API Activity Feed, identifies the directory connector a request was made for. It should not be treated as a connector's `id`, the value used for `{connector_id}` in the beta Connectors API path `/v1/organizations/connectors/{connector_id}`. When the decision was made in claude.ai, the field can hold an older identifier.